Sales says the June campaign's prospects never arrived; marketing says they were sent. Nadia, the campaign manager, watches the Slack debate go in circles because nobody is looking at the actual records.

Claude Tag can check the question against the CRM through a go-to-market connection such as HubSpot or Salesforce. A lead is a prospect record in the CRM, created when someone responds to a campaign. Nadia asks:

```text
@Claude compare the leads the June campaign created against the ones that reached a queue, and post which ones stalled and at what stage.
```

The reply lists the stalled records and the stage where each stopped. For unassigned leads she uses a second prompt:

```text
@Claude which leads from last month's webinar campaign still have no owner, and how long has each been waiting?
```

Asking how long each has waited shows which lead to chase first.